**Worked example: what one team can expect from "Introduction to Evals"**

Priya leads a small team with two Claude features. One sorts incoming support messages into categories with a single call to the Messages API. The other is an agent that researches refund requests. The team reaches Claude through Amazon Bedrock, the sorting prompt works, and nobody has graded it. Priya wants to know what the Claude Academy course "Introduction to Evals" will do for each feature. In that course, an eval is a test on your own cases that gives a number to decide from.

*The sorting prompt* is a direct match. The course is written for people with a working prompt and no graded eval, and its lessons deal with prompts that run as one Messages API call.

*The refund agent* falls outside the course, which does not cover evaluating agents. Priya also wants response times for the sorting prompt, but the course does not measure latency.

*The platform* matters in the lesson called "Evals in production". The course's code calls the Claude API, and the Batch API used in that lesson isn't available on Amazon Bedrock. Moving to Claude Models on Google Cloud (Google managed) would not help, because the Batch API isn't available there either.

Priya enrolls the engineer who owns the sorting prompt. She expects the outcome that the course aims for: the engineer can pick a model and prompt for sorting on the basis of evidence, and can go on checking them after launch.